Downstream skills in Claude for Manufacturing should be able to read data from a newly connected plant system without being modified. That works only if the new system's fields are translated into the plugin's consolidated dataset schema, since data arriving in a connector's own shape merely relocates the problem. The schema is set out in `shared/contracts/consolidated-dataset.md`, and the translation is written up as the field mapping document, one of the outputs of the `custom-connector` skill.